Priya manages a wedding venue and asks Claude, in Claude Code, to regenerate the seating charts for the whole season. The work is done by a tool on an MCP server that her nephew wrote. She watches nothing happen for a while, and then Claude tells her that it received an error and has no charts to show.

This is a tool call timing out. Whenever Claude calls an MCP tool, Claude Code waits for that tool to answer. A tool that stays silent for too long has its call ended, and what reaches Claude is an error message in place of the result. People treat a large download in the same way: they wait while the bar moves and cancel when it stalls for minutes.

Her nephew can prevent the timeout by making the tool send progress updates, short messages that say how far along it is.